**Q: New to this. I want Claude Code's sandboxed commands to touch any file, but keep the network fenced off with GitHub and npm already allowed. What do I paste?**

Add this to your user settings file, `~/.claude/settings.json`:

```json
{
  "sandbox": {
    "enabled": true,
    "filesystem": {
      "disabled": true
    },
    "network": {
      "allowedDomains": ["github.com", "*.npmjs.org"]
    }
  }
}
```

Here `enabled` switches the sandbox on, `filesystem.disabled` drops filesystem isolation while network isolation stays, and `allowedDomains` pre-allows GitHub and npm. The `filesystem.disabled` key belongs in user or managed settings, and certain managed settings can make Claude Code ignore your `true`. Use this configuration only for work you trust: commands can then write anywhere you can, including shell startup files and `~/.claude/settings.json`.